**What an employee-org admin can and can't do for EFS**

*IT manager here. I administer the Claude organization our employees use and nothing else. The product side already has customers on Enterprise Frontier Safeguards. Which part of getting it for staff is mine?*

The setup is yours, but the link isn't. Connecting your internal organization to the one that carries customer traffic takes a person who is an admin of both, and customers already having Enterprise Frontier Safeguards (EFS, in beta) doesn't waive that. Ask such a person to create the link, which is permanent. Once it exists, you can set up EFS yourself in the Claude Console. Until then, don't use your organization to open the Verification Portal or accept terms, since either can block the link.